**Where to change routes and other gateway settings in MCP Tunnels**

The place to edit gateway settings in MCP Tunnels, a private beta feature connecting Claude to private MCP servers, depends on how it was deployed. On Kubernetes with Helm, three settings are managed by the chart (`listen_addr`, `tls`, `tunnel_domain`), and the rest belong in the values file beneath `gateway.config.*`. With Docker Compose, the YAML that the MCP Gateway reads is authored directly:

```yaml
listen_addr: ":8080"
tunnel_domain: abcd1234.tunnel.anthropic.com
tls:
  cert_file: /data/tls.crt
  key_file: /data/tls.key
routes:
  docs: http://docs-mcp.internal:8080
```

That file is `config/mcp-gateway.yaml`.